**Q: Need a curl skeleton for updating a Claude Tag Bundle. Which headers?**

This is the example request for Update Bundle, a beta endpoint in the Claude API's Claude Tag organization API:

```bash
curl https://api.anthropic.com/v1/organizations/claude_tag/bundles/$BUNDLE_ID \
    -H 'Content-Type: application/json' \
    -H 'anthropic-version: 2026-10-21' \
    -H 'anthropic-beta: experimental-claude-tag-2026-10-21' \
    -H "Authorization: Bearer $ANTHROPIC_API_KEY" \
    -d '{}'
```

It sets the version header to `2026-10-21`, the beta header to `experimental-claude-tag-2026-10-21`, and passes the API key as a Bearer token in `Authorization`. Set `$BUNDLE_ID` to the Bundle's identifier, which starts with `capp_`. A Bundle is a named set of access that Claude can use in a Slack channel or workspace. The body `{}` leaves every field unchanged, so add `display_name`, `description` or `instructions` to edit something.